**Troubleshooting: calls to the legacy Usage and Cost API don't work**

*Symptom:* a request to `/v1/organizations/usage_report/messages` or `/v1/organizations/cost_report`, the two endpoints of the legacy Usage and Cost API for Claude, does not work with your credential. Compare your setup with the cases below.

**The key is scoped to one workspace.** Workspace keys, and any other key limited to a single workspace, can't be used here. Switch to a credential for the Admin API, such as a personal or service account key scoped to the whole organization. That key has only the permissions of the user or service account behind it.

**You can't create an Admin API key.** An individual Claude Console account has no way to create one. Set up an organization first at `platform.claude.com/settings/organization`, the Organization settings page in the Claude Console.

**Your organization is on the claude.ai Team plan.** The Admin API, which contains these endpoints, isn't offered to Team plan organizations. A Claude Console organization belonging to your company can use it.

**Your organization is Claude Enterprise (claude.ai).** These endpoints are unavailable. Call the Usage and Cost Analytics API (beta) with an Analytics API key. Enterprise parent organizations have no Admin API keys and are absent from Claude Console, which leaves the Analytics API key as their sole route.

**You want cost data on Claude Models on Google Cloud (Anthropic managed).** Only the usage endpoint is available on that platform. Get cost data from the Usage and Cost Analytics API or the **Cost** page in the Claude Console.